**`hold_key` and `wait` in the browser use tool**

`hold_key` and `wait` are the timed members of `browser_toolset_20260801`, the Claude API's browser use toolset, which your application's executor implements. `hold_key` takes `text` and `duration` and holds that key or chord for `duration` seconds. `wait` takes `duration` and pauses for that many seconds. For both, `duration` ranges from 0 to 30, and `tab_id` is optional. The range is stated to Claude but not enforced by the API, so the executor checks it. An example `hold_key` input:

```json
{ "text": "shift", "duration": 2 }
```